**Q: How do I tell which Docker volume belongs to which session, and how do I remove one? Our self-hosted Claude Managed Agents Compose host has no free disk left.**

Session volumes are named `<project>-ws-<session-id>`. List them and choose one from a session that you no longer need, and then find that session's container by its label:

```bash
docker system df -v
docker ps --filter label=cma-server.session=<session-id>
```

Stop that container with `docker stop`, which also removes it. Repeat this for any session that's filling the disk. Then delete the volume:

```bash
docker volume rm <volume-name>
```

This permanently deletes the volume's files, so copy out anything that you want to keep first. Afterward, PostgreSQL needs a restart.